**Q: What decides whether Claude Desktop offers to keep a moved folder connected, and what do I do when it stays silent?**

Two conditions must hold. Claude Desktop, on a Mac with macOS 14 or later, has to be able to tell that the folder at the new location is the same one you connected, and it has to be able to show both the old and new locations in full. A move to another drive or a very long location are examples of cases where it won't ask.

Without the prompt, Claude can't reach the folder. To use it again, connect it to the session from its new location.